**The `sub` claim and stored elicitation state in MCP**

The `sub` claim is an example of a user identifier taken from credentials acquired through MCP authorization, the OAuth flow between a Model Context Protocol (MCP) client and server. It matters for remote MCP servers that store state for elicitation, the feature for requesting user input through the client. Under specification version 2026-07-28, such a server MUST derive user identification from credentials acquired via MCP authorization when possible. The rule is part of the requirement to securely associate stored state with individual users.